# How to prepare a contribution under the Anthropic SDK for Rust's CLA

1. **Read the agreement.** Open CLA.md in the GitHub repository anthropics/anthropic-sdk-rust. It is the Individual Contributor License Agreement (CLA) v2.2, made with Anthropic, PBC, which owns and manages the project and appears in the text as "the Company."

2. **Expect to sign it.** Anthropic, PBC must hold a signed CLA from each Contributor so that the intellectual property license granted with Contributions is clear. The agreement describes itself as protecting you along with the Company and its users.

3. **Check your employer's rights.** In section 4, Legal Entitlement, you represent that you are legally entitled to grant the license. If an employer has rights to intellectual property you create that includes your Contributions, you represent one of three things: you have permission to make Contributions on that employer's behalf, the employer has waived those rights for your Contributions, or the employer has executed a separate Corporate CLA with Anthropic, PBC.

4. **Confirm authorship and disclose restrictions.** Section 5, Original Creation, has you represent that each Contribution is your original creation; section 7 deals with submissions on behalf of others. You also represent that your submissions include complete details of any associated third-party license or other restriction, such as related patents and trademarks, of which you are personally aware.

5. **Label what you are not contributing.** "Submitted" covers electronic, verbal and written communication sent to the Company or its representatives, including on mailing lists, source code control systems and issue trackers managed by or for the Company to discuss and improve its products. To keep a communication outside that definition, conspicuously mark it or designate it in writing as "Not a Contribution."